The beta header `files-api-2025-04-14` is no longer required for the Claude Files API, which is out of beta. Java applications that still send it can move to `client.files()` and drop the header, provided they use Anthropic Java SDK 2.56.0 or later. One difference to know: requests that keep sending the header get a file's expiry back only when an expiry is set.